Months before finals, a law student wants to memorize rule statements steadily instead of cramming, and she needs a schedule that changes when she falls behind or finishes sessions early.

Anthropic's Claude for Legal includes two agents for this in its `law-student` plugin. Flashcard Drillmaster, run with `/law-student:flashcards`, either generates flashcards or drills them, and it uses Leitner-style buckets, a method of sorting cards into groups for review. Study Planner, run with `/law-student:study-plan`, builds a long-term study plan with scheduled sessions, and the plan is adaptive to session history.

She can create a deck of rules with Flashcard Drillmaster, return to the same command to drill it, and let Study Planner lay out the sessions across the months ahead.